**Questions about extended thinking and prompt cache pre-warming**

*What is a pre-warm?*
It is a Claude API request with `max_tokens: 0`, sent ahead of real traffic so that the prompt cache is already written when the first user arrives. Ideally it repeats the thinking settings of the real requests.

*Which models accept extended thinking?*
Extended thinking is the mode selected by `thinking.type: "enabled"`. Only Claude 4.6 and earlier models and Claude Mythos Preview accept it, so the questions below concern traffic on those models.

*My requests use `thinking.type: "enabled"`. Can the pre-warm send it too?*
No. The API answers `max_tokens: 0` plus that setting with an `invalid_request_error`. A pre-warm consequently has no way to reproduce the thinking configuration of extended-thinking traffic.

*Does that make the pre-warm useless for me?*
It may or may not help. Caching is a prefix match, and the thinking configuration is rendered into the prompt. The outcome depends on where the model renders that configuration, and Anthropic does not document the position per model.

*How do I find out?*
Measure it. Send the pre-warm without `thinking.type: "enabled"`, then send the first real request and read `cache_read_input_tokens` in its `usage` block. That number shows whether the real request read the entry that the pre-warm wrote. Run the test for each model you use.

*I removed the thinking setting and still get `invalid_request_error`. What else is refused?*
Four other combinations fail with `max_tokens: 0`: `stream: true`, `output_config.format`, a `tool_choice` of `{"type":"tool"}` or `{"type":"any"}`, and placement inside a Message Batches request.